A recipe-scaling app built on the Claude API has an eval whose score wobbles by about three points between identical runs. The developer swaps "exact" for "precise" in the prompt, sees the score rise one point, and keeps the edit. A similar tweak later drops it one point, and she reverts that one.

Both decisions were mostly luck. The noise floor is the size of score movement an eval shows without any real change. A change whose effect is smaller than that floor ends up kept or reverted largely by chance.

When hill-climbing, meaning iterating on the app against a fixed eval, spend a round only on a change the eval can see. One exception holds: a fix the app's owner asked for by name still gets its round, and that round's status message should say so if the result is expected to land inside the noise floor.